**`tools` entries and the `name` regex**

`tools` sits at the top level of a Claude Messages API request and holds the definitions of client tools, the ones that your code runs. A definition includes `name`, `description` and `input_schema`. The `description` is plain text covering what the tool does, when it should be used and how it behaves. The `name` must match `^[a-zA-Z0-9_-]{1,128}$`: between 1 and 128 letters, digits, underscores or hyphens.

```python
calculator_tool = {
    "name": "calculator",
    "description": "Perform arithmetic calculations.",
    "input_schema": {
        "type": "object",
        "properties": {"expression": {"type": "string"}},
        "required": ["expression"],
    },
}
```

With the Python SDK, pass it as `tools=[calculator_tool]`.